**Moving risk detection email off a TLS-from-the-first-byte port**

An operator configuring email for risk detection on a self-hosted Claude Managed Agents server might copy port 465 from another mail client. The server reports that choice as a settings error, because 465 is a port where TLS begins with the first byte. The port to use is `587`, followed by a server restart. In the server log, the message for this mistake contains `mail.port: 465 is a port for TLS from the first byte`.